The assistant inside a music school's lesson-booking tool has one delegation option that staff tuned months ago. A developer flips that option to a different mode and assumes its finer details will carry over, since other partial edits always preserved them.

Claude Managed Agents (beta) makes an exception for this case. An agent's `multiagent` block normally merges when the stored block and the update are both of the `multiagent_20261001` type, so omitted settings survive. A setting sent with a new `type`, for example `{"type": "disabled"}`, is handled differently: it replaces the stored setting outright. Fields that it omits take their defaults, and their previous values aren't carried forward.

Whenever the booking tool's update changes a setting's `type`, it should include every field that needs a non-default value. Settings elsewhere in the block that the update doesn't mention still keep their stored values.